**Managing gateway spend from Claude Desktop**

Spend admins of a Claude apps gateway who needed to set pooled budgets or spend limits, check spend, or export spend by group and the history of limit changes could do so from the user menu as of Claude Desktop v4.23118.0, dated 2026-11-05. Two conditions applied in these third-party deployments: people sign in with the gateway's own sign-in, and `bootstrapUrl` sits on the gateway's address. The menu item was named "Apps gateway admin".